**An edit that can cut live tunnel connections before a rollout check**

Rollout checks offer no protection against one kind of edit to a Claude Enterprise MCP tunnel on Kubernetes. The pods that are already running receive the edit at once, and a mistaken outbound rule severs their connections before a check can catch it. The edits that behave this way are those to the egress policy and to any other `networkPolicy` value, and they call for review ahead of deployment.